A fulfillment coordinator at a board game publisher faces launch week. Hundreds of preorders must go out together, some are headed abroad, and a driver has to come to the warehouse to collect them. She wants to know whether Claude can help beyond printing one label at a time.

With the Shippo connector for Claude, it can. Shippo is multi-carrier shipping software, and its connector includes four capabilities that match her week. It runs batch shipments, which process many shipments as a group. It handles customs for international orders, which applies to the games crossing borders. It schedules pickups, so a carrier collects the parcels. It also generates manifests, the documents that list a set of shipments. The connector performs these tasks against the publisher's own Shippo account, reaching carriers such as USPS, UPS, FedEx and DHL.